**Zero data retention (ZDR) starting point**

Zero data retention (ZDR) has a different entry point from Enterprise Frontier Safeguards (EFS) for a business that serves its own customers, known as end customers, with Claude. For ZDR, begin by checking which end customers are eligible. The requirements for promptable and non-promptable offerings, which cover who can be served, how many user profiles are needed and which organization to use, apply when you offer EFS.